`client.files` is the entry point for the Claude Files API in the TypeScript SDK. The Files API is out of beta, so calls through `client.files` are made with no beta header. This form needs `@anthropic-ai/sdk` version 0.119.0 or later. Code written during the beta sends the header `files-api-2025-04-14`, and such code can be migrated off that header.

```typescript
import Anthropic from "@anthropic-ai/sdk";

const client = new Anthropic();
// client.files.upload(...) needs no beta header
```